The interactive canvas that Claude builds on Claude.ai for learning a formula needs no files and no uploads. It is a visual in the chat, such as a blank scatter plot where the user places and drags points. The wording of the prompt does the work: phrases like "mess with," "watch what happens," and "feel why" tell Claude that the user wants something to fill in and manipulate.